Organizations that sign in to Amplitude at `app.eu.amplitude.com` have EU-hosted data and must point Claude Tag at `analytics.eu.amplitude.com` instead of the preset `amplitude.com`. The change is made while adding Amplitude to a bundle (**What's in it > Add > Connector > Amplitude**, keeping **Paste an API key**). On that form, with **Use an API token** selected, the two keys go into **Claude's API key** and **Claude's secret key** before clicking **Connect**, and the host goes into the field named **Allowed websites**.